A landlord has a lease ready as a PDF and a scan of her handwritten signature, and she wants the signature on the last page without printing anything. The PDF Viewer plugin, in the GitHub repository anthropics/knowledge-work-plugins, covers this with its `view-pdf` skill, which gives Claude four steps:

1. Ask her for the path of the signature or initials image.
2. Open the lease with `display_pdf` and check the returned `formFields`, the list of fillable fields, for signature-type fields, or ask which page and position to use.
3. Call `interact`, the tool for follow-up actions, with `add_annotations`, using `type: "image"` at the target coordinates.
4. Call `get_screenshot` to confirm the placement.

Each entry in `formFields` includes a bounding box, which supplies coordinates for the image. The result is a visual signature image and not a certified or cryptographic digital signature.